For a cash flow statement from Arfiti in Claude, the Arfiti plugin shows the server's rows and totals as returned, with no formatter applied. The statement comes with a bridge from opening cash to closing cash and with its reconciliation verdict. In the plugin's Claude marketplace listing, this report is produced by the /cash-flow command.